Some workloads go well beyond a single answer: an agent has to keep running for hours, a research question needs investigation in several steps, or an analysis has to end as a completed spreadsheet, deck, or document. Anthropic's Claude Platform offers a model designed for this combination of hard reasoning and long-horizon agentic work. That model is Claude Fable 5.2, which developers select on the Claude API with the ID `claude-fable-5-2`.